**Six mistaken assumptions about message threads**

Message threads (beta header `message-threads-2026-08-12`) let a Messages API request that sets `thread` send only the new messages of a conversation.

*"The `thread` parameter works on related endpoints."* It doesn't work in Message Batches, where an item that includes it ends with an `invalid_request_error` in the results. Token counting answers it with a 400 error, so a count needs the full conversation plus `system` and `tools`.

*"Old tool results can be cleared as usual."* The context edit `clear_tool_uses_20250919` returns a 400 error on a thread. The sole context editing accepted is `clear_thinking_20251015` with `keep: "all"`, and another `keep` value or a missing `keep` also returns 400.

*"Async tools behave the same on a thread."* Some cases are unsupported. A later turn (a continue request) that sends a `tool_result` block with `status: "running"`, or a subsequent block for such a call, can return a 404 error.

*"Only the request decides whether a thread is allowed."* Organization settings count too. Threads are unsupported where HIPAA readiness is enabled or Inference hooks are turned on.

*"One error lists everything to fix."* Most unsupported requests return 400 `thread_unsupported_request`, and the error names a single condition even if the request meets several. The options are to remove the feature or to send the full conversation without `thread`.

*"A thread is a managed resource with its own price."* No API lists, reads, or deletes a thread, and threads leave pricing and rate limits unchanged. They are available on the Claude API, Claude Platform on AWS, Claude Models on Google Cloud (Anthropic managed), and Claude in Microsoft Foundry.